When a team wants every pull request measured against its own list of requirements, that list can be written as Markdown checkboxes inside the `prompt` given to Claude Code Action, for example `- [ ] Code follows our style guide`. The prompt then asks Claude to judge whether each item is met, to comment on those needing attention and to post one summary comment with the results. Running on the `opened` and `synchronize` types of `pull_request`, this is the "Custom PR Review Checklist" solution in the anthropics/claude-code-action solutions guide.